**Q: Staff org has HIPAA readiness enabled. How do I switch it off so we can get EFS?**

**A:** You can't. HIPAA readiness is a one-way setting: after it's turned on, there is no turning it off, and an organization that has it on can't get Enterprise Frontier Safeguards (EFS).

The rule to follow is preventive. If your company serves Claude to customers and wants EFS (currently in beta) for its internal organization, the separate organization that staff use for their own Claude work, keep HIPAA readiness off there. Check the setting on an existing organization before anyone links it to the one carrying customer traffic, because that link is also permanent.